**Can I make the Anthropic SDK skip retries for Claude fast mode rate limits but keep them for server hiccups, just by setting retries to zero?**

Zero is broader than that. Setting `max_retries` to `0` (the Python name) on the initial `speed: "fast"` request does give you the part you want: a rate limit error surfaces immediately, so your code can resend at standard speed without sitting through the default of up to two automatic retries.

```python
client.with_options(max_retries=0).messages.create(**params)
```

The same value switches off SDK retries for other transient errors as well, including overloaded and internal server errors. Resending after those becomes your application's job. One workable pattern is to drop `speed` on `anthropic.RateLimitError`, and repeat the unchanged request a limited number of times when the status code is 500 or above.